**Q: The network team will open our MCP server to Anthropic, but they want exact CIDR blocks on the ticket. What should I write down?**

Put both of Anthropic's fixed outbound IPv4 ranges on the ticket, as permitted sources of incoming traffic:

```text
160.79.104.0/21
153.61.208.0/20
```

"Outbound" is Anthropic's view: requests such as tool calls leave Anthropic from these addresses and arrive at your server. Add a note that the rule isn't authentication. All Anthropic customers share the ranges, so a matching source address tells you that the request came through Anthropic, not which customer sent it. The server needs another form of access control as well. On Claude Platform on AWS and some other clouds and regions, some calls come from unlisted addresses that can change.